**`storage_already_registered` (HTTP 409)**

`storage_already_registered` signals a duplicate. The Claude API's beta Create External Storage endpoint (`POST /v1/organizations/external_storage`, beta header `efs-2026-10-01`) returns it with HTTP status 409 when the organization already has External Storage for the same bucket and has not deleted it. External Storage is a bucket in the organization's own cloud account that is registered with Anthropic. The code is found in `error.details.error_code`. To locate the entry that already exists, list the organization's External Storage.